**Decision guide: does a request call for the action-creator skill?**

The action-creator skill in Anthropic's Email Agent Demo writes action templates, which are TypeScript files for email operations that a user runs with one click in the chat. Three questions help place a request.

*Who or what starts the operation?* Actions are user-triggered, meaning they are clicked in chat. Listeners are event-triggered and automatic. An operation that the user wants to start by hand is an action, and one that should fire on its own fits the description of a listener.

*Does the request match one of the skill's four use cases?* The skill applies when the user wants to:

- create reusable actions for their own workflows ("I often need to send payment reminders to ACME Corp")
- set up one-click operations for their vendors or customers ("Forward bugs to engineering team")
- automate repetitive email tasks with their specific context ("Archive newsletters from TechCrunch/Morning Brew")
- build personalized email management tools for their business processes

*What details does the request contain?* Before any file is written, the skill tells Claude to parse the request for four things. The user context is the person's specific vendors, customers or teams. The operation is the specific action needed, such as sending to ACME Corp. The parameters are whatever varies per execution, such as an invoice number, a priority level or a number of days old. The frequency is how often the action will be used.

For the work that follows, the skill's frontmatter (the metadata block at the top of its SKILL.md file) permits four tools:

```
allowed-tools: Write, Edit, Read, Glob
```